**Q: We have a Claude Console organization that we use for API work. I assumed the Plugins API comes with any API account, so I can list our plugin versions from there, right?**

That assumption is wrong. The Claude Plugins API, including the List Plugin Versions endpoint (`GET /v1/organizations/plugins/{plugin_id}/versions`), is available only to Claude Enterprise organizations. Claude Platform organizations, the ones managed through Claude Console, do not have access to it. There is a second exclusion as well: an organization with HIPAA readiness enabled cannot use the Plugins API. To list a Plugin's versions, you therefore need a Claude Enterprise organization that does not have HIPAA readiness turned on.